Contextual retrieval, as covered in Claude Academy's "Claude with Amazon Bedrock" course, is a pre-processing step in a RAG (retrieval-augmented generation) pipeline. It sits between two other steps. First the document is split into chunks. Then Claude is asked to add context to each chunk. Only after that is the chunk stored in the retriever database, the store that gets searched later. The added text serves to "situate" each chunk within the larger document.